**`claudeCode.expandByDefault` and `claudeCode.showSelectionActions`**

`claudeCode.expandByDefault` and `claudeCode.showSelectionActions` are VS Code settings for Claude Code's new look, both added in version 2.1.361 on January 6, 2027. The first starts commands and thinking expanded. The second can turn off the Quote and Side question popup that appears on selected text.